**Replacing the hostname in Remote Control session names**

A Claude Code Remote Control session with no explicit name receives a generated one such as `myhost-graceful-unicorn`, where the leading part is the machine's hostname. To have such names begin with something else, like `dev-box`, either set the `CLAUDE_REMOTE_CONTROL_SESSION_NAME_PREFIX` environment variable or pass the equivalent flag, `--remote-control-session-name-prefix`:

```bash
claude remote-control --remote-control-session-name-prefix dev-box
```

Only auto-generated names are affected by this prefix.